**Q:** My understanding is that once Claude Managed Agents accepts an agent's `web_search` and `web_fetch` settings at create time, they're good for every later session. Can I skip handling config errors at run time?

**A:** Keep that handling. Passing validation on create or update is only the first check. Each session checks the web tool config again when it first initializes the tool. If a setting that was accepted earlier is no longer valid at that point, the session emits a `session.error` event and its status becomes `idle`. It does not retry, so waiting won't clear the problem. Have your client watch for `session.error`, correct the setting through a session tools update, and send a new `user.message` to resume the work.